The earnings-preview skill in Anthropic's anthropics/financial-services repository names operational metrics to watch by sector before a company reports. For Tech/SaaS it lists ARR (annual recurring revenue), net retention, RPO (remaining performance obligations) and customer count. For Retail the metrics are same-store sales, traffic and basket size. For Industrials it names backlog, book-to-bill and price vs. volume. These sector lists sit alongside the financial metrics in the skill's Key Metrics Framework step.